**Q: How do I submit my .mcpb so it gets a desktop extension listing in the Claude directory?**

That route has closed. Desktop extension listings in the directory are deprecated, and the directory no longer accepts MCPB submissions.

An MCP Bundle (`.mcpb`), the zip archive containing a local MCP server and its `manifest.json`, still works for internal use and private distribution. Users install the file themselves in Claude Desktop, for example by double-clicking it.

If a directory listing is your goal, there are two options. You can include the local MCP server in a plugin, or you can build a remote MCP server, which reaches people on every surface.